# How to restrict a Claude apps gateway to your internal network

Out of the box, both lists in the `access_control` block of `gateway.yaml` are empty, and the Claude apps gateway serves any client address. Your network is then the only barrier, which deserves attention because a gateway can push managed settings that run commands on developer machines.

**1. Look for existing outside traffic.** While `allow_cidrs` is empty, the gateway notices requests from outside the private ranges but answers them normally. Once per process, it logs a warning and emits an `access.public_client` audit event with the client IP. Link-local addresses (`169.254.0.0/16`, `fe80::/10`) are not treated as public, and probes to `/healthz` and `/readyz` are not examined.

**2. Declare your relays.** A load balancer, port-forward, or tunnel missing from `listen.trusted_proxies` hides the real client: the gateway sees the relay's address, which is usually private, so relayed traffic escapes both the warning and a private allow list. Add the relay there if it belongs there.

**3. Allow the private ranges**, along with any other internal ranges your developers connect from:

```yaml
access_control:
  allow_cidrs:
    - 10.0.0.0/8
    - 172.16.0.0/12
    - 192.168.0.0/16
    - 100.64.0.0/10
    - 127.0.0.0/8
    - "::1/128"
    - "fc00::/7"
```

A non-empty `allow_cidrs` switches the gateway to default-deny. `/healthz` and `/readyz` are exempt from this list.

**4. Carve out exceptions with `deny_cidrs`.** The gateway evaluates it first, so a client that matches it is rejected even when `allow_cidrs` matches too. Both lists use the client address after `trusted_proxies` resolution.

**5. Keep the network closed.** Whatever the lists say, the gateway and everything in front of it should stay unreachable from the public internet.